# Decision guide: which release of the TypeScript Bedrock SDK added what you need?

Anthropic's `@anthropic-ai/bedrock-sdk` package is the TypeScript SDK for Claude on Amazon Bedrock. When a project is pinned to an older version, compare that version with the release that introduced the feature you want.

| Your need | Release that added it | Date |
|---|---|---|
| Bypass local auth requirements with `skipAuth` | 0.22.0 | 2025-05-15 |
| Use structured outputs (added as a beta) | 0.26.0 | 2025-11-14 |
| Authenticate with API keys | 0.27.0 | 2026-04-01 |
| Use message threads | 1.1.0 | 2026-10-22 |
| Use Claude Managed Agents on Amazon Bedrock | 1.2.0 | 2026-12-01 |
| Count tokens on the Bedrock client | 1.4.0 | 2026-12-16 |

**If the need concerns authentication,** two different releases apply. Version 0.22.0 put `skipAuth` on the Bedrock client so that it could bypass local auth requirements. API key support is a separate feature, and it came in version 0.27.0.

**For structured outputs,** keep the status in mind: what version 0.26.0 added was support for the structured outputs beta.

**When the project needs threads, agents or token counts,** it needs a 1.x release. Message threads were added in 1.1.0, Claude Managed Agents on Amazon Bedrock in 1.2.0, and token counting on the Bedrock client in 1.4.0.

**With several needs at once,** the latest of the matching releases sets the target. A project that wants both message threads and token counting on the Bedrock client targets 1.4.0, because 1.1.0 predates the token counting support.